Deciding whether to use Question Targeting, Topic Targeting or Keyword Targeting is one of the choices a Quora advertiser faces, along with telling contextual reach apart from interest and history. In the Claude marketplace, Automations.app's Quora Ads Optimizer plugin covers both matters through its `quora-ads-contextual-targeting` skill.